**Case comparison: three organizations spend their last included Claude API credit**

Three Claude Console organizations each receive API credits from a Claude Max, Ultra, or Team plan. All three use up those credits on the 27th of the month, and each plan's billing cycle renews on the 9th.

**Organization A bought credits earlier in the year.** Its application keeps working, because requests move on to the purchased balance.

**Organization B is invoiced through Anthropic sales.** Usage beyond the included credits is billed in the usual way.

**Organization C has no other credits.** Its API requests stop, and each one returns:

```text
Your credit balance is too low to access the Anthropic API. Please go to Plans & Billing to upgrade or purchase credits.
```

The developer at C expects service to return on the 1st. That date belongs to a different mechanism: the organization's monthly spend cap resets on the first of each calendar month. The credits follow the plan's billing cycle, or arrive monthly on an annual plan. Unless C purchases credits or turns on auto-reload, its requests stay stopped until the next monthly credits arrive, shortly after the payment on the 9th is processed.

Reviewing the cycle, the developer finds that a weekly report generator consumed much of the balance, although no one reads the reports until the following day. Work that tolerates a delayed response belongs on the Message Batches API, where it costs 50 percent less. Moving the reports there leaves more of the next credit for the interactive parts of the application.